Priya maintains the website of a small bakery chain and keeps typing the same kind of request into Claude Code: a dead button here, a misspelled message there. She wants one short command that accepts a plain description of the glitch.

Anthropic's plugin-dev plugin, in the claude-plugins-official repository, has a command-development skill whose file `simple-commands.md` shows an example that fits. The `/quick-fix` slash command is a Markdown file at `.claude/commands/quick-fix.md`. It opens with YAML frontmatter, the settings block between the `---` lines, and its body starts like this:

```markdown
---
description: Quick fix for common issues
argument-hint: [issue-description]
model: haiku
---

Quickly fix: $ARGUMENTS
```

`$ARGUMENTS` stands for the description she types after the command name, and `argument-hint` documents what that text should be. Priya runs it as the example does:

```
> /quick-fix button not responding to clicks
```